**Beta Service terms for Claude Platform OAuth**

Beta Service is the status of Claude Platform OAuth, and Linked billing (billing Claude API requests to an approving customer's Claude organization) is built on it. The status means prerelease software. It is provided under the developer's agreement with Anthropic, for example the Commercial Terms of Service, and under the Service Specific Terms. During the beta, three things can change: endpoints, parameters and behavior. Anthropic also warns that the service might not be suitable for production use.